Consider two scripts that both ask a Claude Managed Agents session (beta) to list the TODO comments in a project. The first posts its `user.message` and connects afterward, so anything emitted in the gap is absent from its stream. The second connects before sending, as in this Python SDK code, where `session` is an existing session:

```python
with client.beta.sessions.events.stream(session.id) as stream:
    client.beta.sessions.events.send(
        session.id,
        events=[
            {
                "type": "user.message",
                "content": [{"type": "text", "text": "List the TODO comments"}],
            },
        ],
    )
```

The second script avoids the race condition, because a session event stream excludes everything emitted before it opens.